**Glossary: five Plugins API fields for Claude Enterprise administrators**

The entries below describe fields returned by the Plugins API, which is open to Claude Enterprise organizations only (not Claude Console organizations, and not those with HIPAA readiness enabled).

**`target` (on a share).** A share records whom the owner of a member-owned plugin has shared it with. The audience is `organization` for all members, `rbac_group` for a group, or `organization_member` for one person, as in `{"type": "organization_member", "user_id": "user_01WCz9BvGLdMYRUMmcAxMWvW"}`. Listing shares takes the `read:plugins` scope, and `target_type` restricts the list to one audience.

**`granted_at` (on a share).** The time the share was given, until the owner changes the share in claude.ai; from then on it is the time of that change. Shares are listed by this field, newest first.

**`default_installation_preference` (on a marketplace).** For an organization marketplace, the organization-wide installation value used by each of its plugins that has no setting of its own. It reads `not_available` when nobody has ever set it. A member's personal marketplace reports `null`.

**`organization_installation_preference_inherited` (on a plugin).** Shows whether an organization-owned plugin follows that marketplace default. Deleting the plugin's `organization` installation setting turns it to `true`: the plugin adopts the default and keeps following it when it changes. Settings held by groups survive that deletion.

**`last_sync_read_sha` (on a marketplace).** The commit that the latest synchronization read from the repository, such as `9fceb02d0ae598e95dc970b74767f19372d61af8`. The versions served to members did not necessarily come from it. A marketplace that is not synchronized carries `null` here.